An IT administrator at a publishing house rejects an editor's plea for a larger spending allowance and wants to send a note stating the cap that still applies and how much has been spent. He planned to pull those numbers from a separate report. The response from the Claude API's Deny Spend Limit Increase Request endpoint may already hold them. Its `SpendLimitIncreaseRequest` object includes `spend_summary`, which is a `SpendSummary` or `null`. A `SpendSummary` is the per-member effective-limit report row from `GET /spend_limits/effective`, with the fields `actor`, `amount`, `auto_raise`, `currency`, `period`, `period_to_date_spend`, `scope`, `source` and `spend_limit_id`. He can take the cap from `amount` and the spending from `period_to_date_spend`, after checking that `spend_summary` is not `null`.